A newly hired architect is handed a folder of code from an acquired company, and nobody can tell her for certain which languages or build tools it uses. Check 1 of the `modernize-preflight` command, part of Anthropic's code-modernization plugin for Claude Code, is titled "Detect the stack". It tells Claude to fingerprint `legacy/$system`, the path where the plugin keeps the named system's code as a copy or a symlink, using file extensions and manifests.

The fingerprint covers the languages, the build system, and the deployment and config descriptors. Claude then reports what it found together with the rough file split. A later check in the same command uses the detected stack to find the matching compiler or interpreter and prove that it works on this code.